**Upgraded projects and the `chan_` ID**

An upgraded project is created by upgrading a classic project, the kind that bundles chats. The upgraded project gets its own ID starting with `chan_`, and the classic project keeps its `claude_proj_` ID. As a result, reports from Claude Platform's Usage and Cost Analytics API (beta header `analytics-usage-cost-2026-08-24`) can list the project under both IDs. When filtering for such a project, add an entry for each ID:

```
claude_project_ids[]=claude_proj_...
claude_project_ids[]=chan_...
```